Skipping the finance figure and the majority owner is allowed for one kind of university only, the public kind, which in addition must point to a government web page that names it. Leaving out the registration number is allowed for every university, public or private, and each one collects an accreditation ID as an added detail. These rules apply when a university seeks Anthropic's approval for Enterprise Frontier Safeguards, which is in beta.